`CLAUDE_CODE_DISABLE_WEB_FETCH` is a Claude Code environment variable that turns off WebFetch, the tool Claude uses to fetch content from the web. Anthropic added it in Claude Code 2.1.285, released on September 29, 2026. Since the variable arrived in that version, check that an installation is recent enough before relying on it:

```
claude --version
```